**Once I cache my system prompt for Claude, it stays cached for the rest of the day, right?**

No, the cache is much shorter-lived than that. The Claude Academy course "Claude with Google Cloud's Vertex AI" gives the prompt cache a lifetime of 5 minutes. Prompt caching stores Claude's processed version of content such as a system prompt on the first request, so that follow-up requests with identical content can read it instead of processing it again. That stored entry is temporary.

To see what happened on a given request, check the usage field of the response. `cache_read_input_tokens` means the content came from the cache, and `cache_creation_input_tokens` means Claude wrote it to the cache.